**Q: If I raise Claude's effort only on the hard user turns, how do I know which ones are hard?**

Something in your system has to make that decision, and there are two options. Where the application already knows the task type, use that to choose the effort level for the turn. Otherwise, use a classifier. A classifier has its own cost and makes its own mistakes, and both count when you judge whether the scheme pays off.

Per-turn effort trades capability for cost, so validate it on your eval as you would any other tradeoff in Claude API spending. It suits workloads where a sweep of effort levels gave mixed results. Apply it through the per-message form of effort, where that is accepted, since that form keeps the cached prefix.